# Worked example: handing a web task to Claude Cowork

Priya, on a Max plan with Claude Desktop for macOS, wants opening hours collected from several museum websites while she finishes a presentation.

**Choosing the browser.** Claude Cowork offers two. Claude in Chrome is an extension that works in her own Chrome, on the page she has open and with the accounts she is signed in to, which suits work in front of her. The built-in browser is Claude's own browser within Claude Desktop; it needs no installation and doesn't touch her tabs or logins. She is handing off the web work, so the built-in browser fits, and it is her preferred browser.

**Running the task.** The browser opens in the side panel next to the task, and Priya can watch Claude open sites, read pages, click and type. A link she clicks in the transcript opens in that panel too. Before acting on each site for the first time, Claude asks permission. High-risk sites are blocked and safety checks compare every action with her request. These measures reduce, without removing, the risk of prompt injection (hidden webpage instructions that try to redirect Claude), so she uses sites she trusts and would stop the task if something looked off.

**Continuing on mobile.** A second task started from Claude Mobile uses her desktop app's browser, provided the app is open and online. Had she preferred Claude in Chrome, the task would use the extension directly, needing a session connected to a desktop but not an open Claude Desktop app.

**If the browser is unavailable.** When her preferred browser can't be used, Claude says so and continues with the other. If she had asked for the built-in browser by name, Claude would say so and ask before switching.